Lucía is a freelance Go developer wiring an agent into a travel agency's booking site. She has to start a fresh run when a customer opens a request, fetch it again when the page reloads, and sometimes change it afterward.

Sessions in the Anthropic Go SDK match those three steps, through beta methods under `client.Beta.Sessions`. `New` creates a session with POST /v1/sessions. `Get` and `Update` share the path /v1/sessions/{session_id}, the first with GET and the second with POST.

```go
// newParams is an anthropic.BetaSessionNewParams
session, err := client.Beta.Sessions.New(ctx, newParams)

// query is an anthropic.BetaSessionGetParams
session, err = client.Beta.Sessions.Get(ctx, sessionID, query)

// updateParams is an anthropic.BetaSessionUpdateParams
session, err = client.Beta.Sessions.Update(ctx, sessionID, updateParams)
```

All three return `*anthropic.BetaManagedAgentsSession`, which is why one `session` variable can hold each result.